For lookups of an IP, a company, a currency, a network or an ASN, one plugin in the Claude marketplace offers tools named `lookup_ip`, `lookup_company`, `lookup_currency`, `lookup_network` and `lookup_asn`. Two further IP tools, `get_my_ip` and `bulk_lookup_ip`, sit alongside them. All seven belong to the IPGeolocation.io MCP Server, which ipgeolocation.io provides as its official MCP server.